**So my Claude Managed Agents session was halfway through a refactor and now it's sitting at `budget_reached`. Do I have to throw it away and start over?**

No. The work is paused because the session hit its budget, the hard spend cap set at creation. An accepted budget update resumes the paused work. Post a new cap to the same session, choosing an amount that exceeds the list cost already consumed:

```bash
curl -X POST https://api.anthropic.com/v1/sessions/$SESSION_ID \
  -H "Content-Type: application/json" \
  -H "x-api-key: $ANTHROPIC_API_KEY" \
  -H "anthropic-version: 2026-10-21" \
  -H "anthropic-beta: managed-agents-2026-04-01" \
  -d '{ "budget": { "type": "limit", "max_list_cost": { "amount": "4000", "currency": "USD" } } }'
```

Amounts are cents in an integer string, so `"4000"` sets a $40.00 cap.